**Worked example: matching a site owner's questions to Google Search Console by PaidSync.ai**

Suppose a site owner has several questions and turns to Google Search Console by PaidSync.ai, a Claude marketplace plugin whose Google Search Console skills are meant for site owners and for SEOs, meaning people who do search engine optimization. Each question below is matched to what the plugin's listing describes.

*"A page of mine isn't on Google. Why?"* This falls under the first topic in the listing, the reasons that pages are not on Google.

*"Where are my clicks going?"* The listing says that the skills show which queries and pages are losing clicks.

*"This page seems to get few clicks for where it ranks. What can I change?"* Pages that earn too few clicks for their rankings are a topic of their own, and the listing attaches title and description fixes to it.

*"Can someone look at my sitemap and robots.txt?"* A check of both is among the listed skills.

*"I also have an ad account. Can that be handled, and could something change without my say?"* This question concerns the PaidSync connector that is bundled with the plugin. By the listing's account, the connector also manages ad accounts. The owner would see any change from the connector before it happens, and the connector would make it only once the owner had approved it. Under that description, a change the owner has not approved is not made.